A developer building a medical-literature assistant wants the agent to read only from trusted journals, and she has a spreadsheet of 90 sites merged from two teams. She pastes the whole column into the agent definition, and creating the agent fails.

In Claude Managed Agents, the `web_search` and `web_fetch` tools are restricted with `allowed_domains` or `blocked_domains` on each tool's `configs` entry in `agent_toolset_20260401`. Each list must hold 1-64 domains, each 1-255 characters long, with no duplicates inside the list. A violation returns a 400 `invalid_request_error` on agent create or update, and on a session create or update that supplies `tools`. The message names the list and the zero-based index of the entry.

Her list is over the cap, and the merge may have repeated some sites. She removes the duplicates and trims the list to 64 entries or fewer.